**Diagnosis: the spend dashboard suddenly shows zeros**

A dashboard for a Claude Enterprise organization is fed by this Python SDK loop over `GET /v1/organizations/spend_limits/effective` in the Spend Limits API (scope `read:spend_limits`):

```python
client = anthropic.Anthropic()

for row in client.beta.organization.spend_limits.effective.list(limit=20):
    if row.scope.type == "user":
        print(row.scope.user_id, row.period_to_date_spend, row.amount or "unlimited")
```

A zero in the output has three possible explanations, depending on the column and the date.

**Spend dropped for everyone near month end.** Check the clock in UTC. The `period` is the recurring window over which a limit is enforced and spend resets, and the only supported value is `monthly`, which resets at 00:00 UTC on the first of each calendar month. Teams west of UTC see the reset while their local date is still the last day of the old month. Code should accept other `period` values, since the set is open, and should identify a limit by `(scope, period)`.

**Spend reads `"0"` mid-month.** The reading might be temporarily unavailable. `period_to_date_spend` is informational rather than transactional, so don't trigger a limit change from one zero. Normal values are minor currency units and may include a fraction, like `"41280.125"`.

**The limit column reads `"0"`.** On an effective row this is a real setting: the member cannot use Claude beyond their plan's included usage. It is the opposite of `null`, which the loop prints as "unlimited". That fallback is wrong for configured rows from `GET /v1/organizations/spend_limits/{id}`, where `null` means only that no numeric limit is set.